**I've always assumed GitHub's Re-run button works on any check. A contributor opened a PR from their fork, Claude's review failed, and I was about to hit Re-run. Is that right?**

Not for this pull request. With Claude Code's Code Review, clicking **Re-run** on the **Claude Code Review** check in GitHub's **Checks** tab retries a review titled **Code review failed** or **Code review timed out** only when the pull request isn't from a fork.

For the fork case, post `@claude review` as a top-level comment instead. The commenter needs write, maintain, or admin permission on the base repository. Before using either method, read the check run's summary: if it says a new review of the commit has been queued automatically, wait for that one.